**Q: I just started on our service desk and we use LogMeIn Resolve for tickets. What could I do with the queue from inside Claude?**

The LogMeIn Resolve connector for Claude can, according to its marketplace listing, read the ticket queue, draft updates, and open tickets with the right service and priority already set. Its helpdesk tools include these five:

```
create_helpdesk_ticket
add_helpdesk_ticket_comment
get_helpdesk_ticket
get_helpdesk_ticket_history
get_helpdesk_services
```

You ask in plain language, and the connector acts on your behalf as the signed-in technician, within the Resolve permissions you already hold. The listing says read actions never change data, while creates and updates are yours to approve, so opening a new ticket is your decision.